Nightly reorder suggestions for a hardware store's paint counter have stopped, and the job that produces them shows as paused. Nobody remembers pausing it, though a network engineer did block an MCP server's host that week.

The server did the pausing. Self-hosted Claude Managed Agents pauses a scheduled deployment, a job that starts sessions on a schedule, when something it uses is archived or missing. An environment and a vault are two examples of such dependencies. A blocked MCP server host produces the same pause.

The developer first checks the scheduled deployment's runs to read the error. Recovery then takes two actions from the person who created the scheduled deployment: fix the error, which here is the blocked host, and unpause the scheduled deployment.